**A cleanup that also removes the company's review rules**

During a tidy-up of old integrations, Björn, an IT administrator, is about to remove an app from a quiet repository named `claude-config`. He has also marked its one YAML file for deletion.

Either action ends the Claude Approvals organization policy. The organization's rules stop applying if you delete its policy file, `.claude/approvals.yml`, or remove the Claude GitHub App from the config repository.

If that is what Björn intends, two steps come first. He removes each `"@name"` and `org/<name>` reference, which point to shared locals and classifiers, from the repositories' policy files. In each repository that will have no rules, he checks how GitHub treats stale approvals and stops requiring the **Claude Approvals** check. Afterward, he dismisses Claude's approving reviews on the open pull requests in those repositories.